**Worked example: matching Lattice's rationale to its Claude plugin tools**

Lattice's Claude marketplace listing argues that performance management is not confined to performance management software. It says the work also happens in meetings, feedback, goals and updates, and increasingly in the AI tool a person opens before their email. One way to study the Lattice plugin is to take each place named in that argument and look for it among the names of the 20 tools the plugin lists.

1. **Feedback.** The word appears in one tool name, `find-feedback`.
2. **Goals.** The matching name is `list-goals-for-employees`.
3. **Meetings.** No tool name contains the word "meeting." The nearest name is `find-one-on-ones`.
4. **Updates.** Three of the 20 names contain "update," among them `list-updates-for-employee`.
5. **The AI tool.** This item is not a tool name. In Lattice's description, Claude is the place where the context from the other items is connected.

Running the exercise in reverse shows names that go beyond the places in the rationale. `list-grow-competencies-for-employees` refers to grow competencies, which Lattice's rationale does not mention. Other names refer to employees, departments and reviews.

The result is a short list to remember. Four tools each stand for a subject of their own: `find-feedback`, `list-goals-for-employees`, `list-grow-competencies-for-employees` and `find-one-on-ones`. Together with the tools for employees and departments, reviews and updates, they make up the 20 in the Lattice plugin for Claude.